Ingrid coordinates facilities at a regional hospital group. Her equipment inventory sits in a shared list on the company intranet, and her meeting notes live in a digital notebook. Her employer runs the Claude desktop app through its own model provider, and she wants to know whether Claude can reach those places.

On Dec 10, 2026, the Claude changelog announced that the built-in Microsoft 365 connector in Claude Desktop on third-party (3P) now works with SharePoint lists and HTML pages, OneNote, and sharing links. Claude Desktop on 3P sends model inference through a provider that the organization configures.

The access extends only as far as the connector's permission settings allow. Ingrid's admin chooses which additions are usable through the connector's scope setting, and OneNote needs its new permissions added there. Her next step is to ask the admin whether SharePoint lists and OneNote are included.